A hardware startup scans prompts to Claude for unreleased chip designs. To save work, a developer proposes skipping the scan whenever a request says it came from a desktop app, since the team does its design work on office machines.

The labels behind that shortcut aren't reliable enough for it. With Inference hooks, available to Claude Enterprise organizations, Anthropic sends governed requests to an AI security server that returns allow or deny verdicts. Each request carries `source.application`, the Claude product, and `source.client`, the kind of app. Both can depend on what the app reports about itself, and Anthropic doesn't verify that report.

These fields are advisory routing metadata, not a trust boundary, so a security-critical decision shouldn't rest on them alone. The startup scans the transcript whatever `source.client` says and uses the two fields to sort flagged requests into review queues.